# FAQ: hosts for Claude Code plugins, updates, and release notes

**Where do plugins come from?**
It depends on the plugin. GitHub-hosted marketplaces and plugins, among them the official Anthropic marketplace, are cloned from `github.com` over HTTPS or SSH. npm-source plugin packages and plugins' Node.js package dependencies come from `registry.npmjs.org`. Plugin executables download from `downloads.claude.ai`.

**Our firewall blocks outbound SSH. Can Claude Code still clone plugins?**
Set `CLAUDE_CODE_PLUGIN_PREFER_HTTPS=1`, and GitHub `owner/repo` sources are cloned over HTTPS only.

**Is `api.github.com` required as well?**
No. It serves PR review status and auto mode's repository visibility check for `github.com` repositories. With the host blocked, Claude Code runs without those checks.

**Why does Claude Code contact `storage.googleapis.com`?**
The install counts and metadata displayed in `/plugin` come from there. Versions prior to 2.1.116 also use it for the native installer and native auto-updater.

**What else uses `downloads.claude.ai`?**
The native installer, the native auto-updater, and update version checks.

**We use the native installer. Can we block the npm registry?**
Blocking it affects more than npm and bun installs of Claude Code itself. Plugin installs need `registry.npmjs.org`, and so do MCP servers launched with `npx`.

**Why is there a request to `raw.githubusercontent.com` right after an update?**
That host has the changelog feed behind `/release-notes`. An interactive session fetches it in the background at startup when the cached changelog doesn't yet cover the running version, and the first start after an update is such a case. Non-interactive and cloud sessions never fetch it.